A university library's part-time developer, Kwame, is building a Zoom chat bot that answers questions about opening hours. Students will either write to it directly or trigger one of its commands, and he needs to know which incoming signal tells his server that this has happened.

Both cases arrive under one name. According to the Team Chat webhook events reference in the partner-built Zoom plugin, part of Anthropic's knowledge-work-plugins repository on GitHub, the Zoom Chatbot API event `bot_notification` fires when a user messages the bot or triggers a command. A webhook event is a request delivered to the bot's server to report an occurrence, and its type says what occurred.

Kwame therefore routes `bot_notification` to the code that answers students. That code has to deal with plain messages as well as commands, because the reference assigns both to this event type.